`Object.entries(message.modelUsage)` turns the per-model usage map on a TypeScript Claude Agent SDK result message into pairs of model name and usage entry. Each entry exposes `costUSD`, `inputTokens`, `outputTokens`, `cacheReadInputTokens` and `cacheCreationInputTokens`. The `costUSD` figure is estimated on the client and is not authoritative billing data, so it shouldn't be used to bill end users.

```typescript
import { query } from "@anthropic-ai/claude-agent-sdk";

try {
  for await (const message of query({ prompt: "Summarize this project" })) {
    if (message.type !== "result") continue;

    for (const [modelName, usage] of Object.entries(message.modelUsage)) {
      console.log(`${modelName}: $${usage.costUSD.toFixed(4)}`);
      console.log(`  Input tokens: ${usage.inputTokens}`);
      console.log(`  Output tokens: ${usage.outputTokens}`);
      console.log(`  Cache read: ${usage.cacheReadInputTokens}`);
      console.log(`  Cache creation: ${usage.cacheCreationInputTokens}`);
    }
  }
} catch (error) {
  console.error(`Session ended with an error: ${error}`);
}
```